**Q: My request to build a small spreadsheet with Claude Skills has been running for over a minute. I expected chat-like speed. Is it stuck?**

Probably not. The Claude Cookbook notebook "Claude Skills for financial applications" (October 15, 2025) puts a simple 2-sheet Excel dashboard at about 1-2 minutes of generation time. It gives the same 1-2 minute estimate for its 4-slide executive PowerPoint presentation. Both figures are for the notebook's own examples, which call the Excel (`xlsx`) and PowerPoint (`pptx`) Skills from Python through beta Messages requests to `claude-sonnet-5-5` with the code execution tool. If speed matters for Excel, the notebook recommends 2-3 sheets per workbook, a size that its authors found generates quickly.